A tab's reported address changes over a session of the browser use tool (`browser_toolset_20260801`) on the Claude API. The first report, sent when the tab is created, gives the URL it was opened at and ignores any redirect that follows. Each subsequent report gives the tab's then-current URL, so a redirect target appears there. The opening-address rule applies to the `url` field of the new entry in the `browser_state` tab report that answers a `new_tab` call.